**Repeated requests, no cache reads: what to inspect**

An application sends what looks like the same prefix to the Claude API again and again, yet nothing is ever served from the prompt cache. Four checks cover the typical causes. Does the list of tools differ between calls? Are object keys emitted in an order that can change? Does the system prompt contain a UUID? Does it contain `Date.now()`? Each of these alters the bytes of the prefix. Such a cause is called a silent invalidator, and the field that exposes it is `response.usage.cache_read_input_tokens` staying at zero.